`ZOOM_APP_CLIENT_ID`, `ZOOM_APP_CLIENT_SECRET`, `ZOOM_APP_REDIRECT_URI` and `SESSION_SECRET` are the four environment variables that the in-meeting apps guide lists for a Zoom App. That guide belongs to the partner-built Zoom plugin for Claude in the anthropics/knowledge-work-plugins repository, and it covers apps that run inside the Zoom client during meetings. Three of the names share the `ZOOM_APP_` prefix, while `SESSION_SECRET` does not.